**Ordering, filters and page size on `GET /v1/organizations/plugin_marketplaces`**

The `plugin_marketplaces` list endpoint of the Plugins API, `GET /v1/organizations/plugin_marketplaces`, returns two kinds of marketplace together: those the organization owns and the personal ones belonging to members. Results come newest first, sorted by `created_at` descending. Two filters narrow them: `owner_type`, which takes `organization` or `user`, and `source`. The `limit` parameter accepts values from 1 to 1,000. Calls need an Enterprise Admin API key, and the scope for this endpoint is `read:plugins`. The Plugins API serves Claude Enterprise organizations only; Claude Platform (Claude Console) organizations and organizations with HIPAA readiness enabled cannot use it.